An empty bucket shortly after setup doesn't mean that setup failed. With Enterprise Frontier Safeguards (beta), selecting your own Amazon S3 bucket for a workspace takes effect after a delay. In the meantime new objects might not show up, and Sealed Safety Data from the workspace's requests might be sent to Anthropic-managed storage. One kind of workspace on Claude Platform is handled differently: while it waits, Anthropic retains no more of its data than its earlier arrangement allowed. That is an existing workspace receiving its first bucket while on Legacy Zero Data Retention (ZDR).